**The `tools` parameter of the Claude Messages API**

`tools` is an optional body parameter of `POST /v1/messages` in the Claude Messages API. It holds an array of definitions of tools that the model may use. Once a request includes `tools`, the response can contain `tool_use` content blocks, each representing the model's use of one of those tools. For client tools, which run on the developer's side, the developer executes the tool with the input that the model generated. Sending the outcome back to the model in `tool_result` content blocks is an optional follow-up step.